Hannah, a teacher who builds coding exercises, keeps a long prompt below the settings of her Claude Code plugin. She likes to divide it with a dashed line and worries that the script will mistake that divider for the edge of the settings.

A `.claude/plugin-name.local.md` file has YAML frontmatter between two `---` lines and a markdown body after them:

```markdown
---
field: value
---

# Body

Here's a separator:
---

More content after the separator.
```

According to the plugin-settings parsing guide in the plugin-dev toolkit (anthropics/claude-plugins-official), body extraction still works on such a file, because only the first two `---` markers delimit the frontmatter. The `awk` pattern increments a counter at each `---` line, skips that line, and prints lines once the counter has reached 2.

```bash
BODY=$(awk '/^---$/{i++; next} i>=2' "$FILE")
```